**Q: I've been stuffing my whole monthly-report procedure into Claude Cowork's Instructions. That's what they're for, right?**

That procedure belongs in a Skill. Instructions are background rules that Claude follows on every task, whatever you happen to be working on, so they suit general matters like tone and formatting. A Skill is an instruction file for one specific kind of task. It loads only when relevant, and you can share it with teammates. The dividing line in Cowork is that general rules go in Instructions and a repeatable process goes in a Skill. Keep "write concisely" in Instructions, and move the monthly-report steps into a Skill that loads when you do that report.